**What to supply before asking for a process diagram**

A flowchart has to reflect how a procedure is organized, where its choices occur and how one step leads to the next. That information comes from the written procedure itself. For this reason, someone who wants Claude to chart a process needs to upload the procedure document as a file. A PDF of an implementation playbook is one example, and from it Claude picks out the structure, decision points and flow logic to draw.